**`eager_input_streaming` on a custom tool in the Claude Messages API**

`eager_input_streaming` is an optional field on a custom tool definition in the Claude Messages API that takes a boolean or null. Set to `true`, it streams the tool's input parameters incrementally while they are generated, with types inferred on the fly rather than the full JSON output being buffered. Set to `false`, it disables streaming for that tool, and this holds even when the fine-grained-tool-streaming beta is active. Null is the default, under which behavior is determined by the beta headers.

```json
"eager_input_streaming": true
```